While tidying her working copy, a technical writer named Elise opened `.claude/settings.local.json` and found a list containing the word `memory` that she didn't remember adding. The day before, Claude Code had asked whether to allow the docs project's `memory` server, and she had said yes to that one only.

That approval is where the entry came from. When a user approves an individual server from a project's `.mcp.json`, the file defining the project's MCP servers, in the approval dialog, Claude Code writes `enabledMcpjsonServers` to `.claude/settings.local.json`:

```json
{
  "enabledMcpjsonServers": ["memory"]
}
```

The key holds server names as `.mcp.json` spells them, and Claude Code connects those servers without asking. Had Elise approved all servers at once, Claude Code would have written `enableAllProjectMcpServers` to the same file. A `disabledMcpjsonServers` entry for `memory` would still reject the server.